**A report job versus a chat reply**

Two Claude API workloads can react differently to the same edit. A job that is judged by when its long report is finished usually spends most of its time on writing output, so removing input mostly saves money. A chat interface that is judged by how quickly the reply starts gains speed from having less uncached input. The edit in both cases is prompt trimming, which is a latency lever only where the first token is the wait that matters.